Setting `console.url` gives the alert emails of a self-hosted Claude Managed Agents server their link. Its value is the address where people open the console on the server:

```yaml
console:
  url: https://cma.example.com
```

The three required email settings are `mail.host`, `mail.from` and `mail.recipients`, so `console.url` is optional, but an alert has no link without it. If the settings file already has a `console` section, add `url` there, because the server doesn't start with two such sections.